A project-tracking tool launches with a single login button, which uses the customer's Claude account. The founder wonders whether a second login method is worth building.

Apps that use Sign in with Claude, which is in beta, should give every account another way to log in, because access through Claude can disappear in two ways.

First, some people in Claude Enterprise organizations can't sign in with Claude, and having registered that way earlier doesn't exempt them.

Second, a user can delete their Claude account. From then on, Claude no longer works as their login. Anthropic sends the app no notification of the deletion, so the tracking tool can't rely on an alert to trigger cleanup or recovery. What happens to that person's account in the tracking tool is the founder's decision.